**Q: We never set anything about `command` plugin sources in Claude Code, yet they stopped working after we turned on `allowManagedHooksOnly`. Related?**

Yes. The controlling key is `disableCommandPluginSources`, and when it is unset it follows `allowManagedHooksOnly`. Setting it explicitly looks like this:

```json
{
  "disableCommandPluginSources": true
}
```

When `true`, it blocks `command` plugin sources. It also blocks marketplace `headersHelper` commands, except for a marketplace that managed settings themselves declare.

`disableCommandPluginSources` requires Claude Code v2.1.229 or later, and the `headersHelper` block requires v2.1.238 or later. It is a managed-only key, so Claude Code reads it only from the managed settings your organization deploys, and it has no effect in user or project settings files.